**Adding a User to a Workspace with the Claude API**

The Claude API's Create Workspace Member endpoint puts a User into a Workspace. A Workspace Member is the record that ties one User to one Workspace with a role, and this endpoint creates that record. It is called with the POST method:

```
POST /v1/organizations/workspaces/{workspace_id}/members
```

Three pieces of information define the new membership, and they travel in two places. The Workspace is named in the URL: `workspace_id` is a string path parameter that holds the ID of the target Workspace, and it is not part of the request body. The body carries the other two pieces. The `user_id` parameter is a string holding the ID of the User being added, and the `workspace_role` parameter sets the role that the new Workspace Member receives.

The endpoint answers with a `WorkspaceMember` object, which has four fields:

- `type`, the object type. For Workspace Members it is always `"workspace_member"`.
- `user_id`, a string identifying the User.
- `workspace_id`, a string identifying the Workspace.
- `workspace_role`, the role of the Workspace Member.

The request splits its inputs between the path and the body, while the response gathers all three into one object. A program that reads a `WorkspaceMember` object therefore finds the Workspace ID as an ordinary field next to the User ID and the role, even though it supplied that ID in the URL when making the call.